**Keeping reasoning off the screen with an always-on model**

A product may want users to see only Claude's answer, without the reasoning behind it. On a Claude model whose thinking is always on, that needs no setting, because leaving out the thinking text is already the default. Whether the model thinks and whether its thinking text is returned are separate matters. Trying to get the effect by turning thinking off backfires on these models, since the Claude API responds with a 400 `invalid_request_error` to `thinking: {"type": "disabled"}`.